**We run services in several languages. What's the region option called in each SDK for Claude Platform on AWS, and are we limited to a few regions?**

All AWS commercial regions are supported. You can set the `AWS_REGION` environment variable, or pass the region when you create the client. The name varies by SDK language:

| Language | Option |
| --- | --- |
| Python | `aws_region` |
| TypeScript, PHP | `awsRegion` |
| Go | `AWSRegion` |
| Java, Rust | `.region()` |
| C# | `AwsClientOptions.AwsRegion` |

In Python, using the `AnthropicAWS` client class:

```python
from anthropic import AnthropicAWS

client = AnthropicAWS(aws_region="us-west-2")
```

Each Claude Platform on AWS workspace is bound to one region, so choose the value that matches your workspace.